Whether a developer reads a Managed Agents idle event, a `fallback` block or `messages` on the Claude API, the refusal category comes from the same list of values, and that list can grow. Only the field name changes with the location. The idle event uses `stop_details.category`, the `fallback` block uses `trigger.category`, and the API reference entry for `messages` gives `refusal_stop_details.category`.